An inventory tool that only reads workspaces on Claude Platform on AWS makes two kinds of request, and AWS IAM authorizes them separately. Enumerating workspaces with `GET /v1/organizations/workspaces` operates at the account level and requires the account-scoped action `ListWorkspaces`, granted on `Resource: "*"`. Looking up one workspace with `GET /v1/organizations/workspaces/{id}` requires a different action, `GetWorkspace`. Both names take the `aws-external-anthropic:` prefix in a policy.